**`client.messages.count_tokens` with an image**

In the Anthropic Python SDK, `client.messages.count_tokens` measures how many input tokens a request containing an image will use. Pass a user message holding a base64 image block and a text block, then read `.input_tokens` from the result. Here `MODEL` is your model ID and `image_b64` is the JPEG encoded as a base64 string.

```python
import anthropic

client = anthropic.Anthropic()
tokens = client.messages.count_tokens(
    model=MODEL,
    messages=[{
        "role": "user",
        "content": [
            {"type": "image", "source": {
                "type": "base64",
                "media_type": "image/jpeg",
                "data": image_b64,
            }},
            {"type": "text", "text": "Describe the visible damage."},
        ],
    }],
).input_tokens
```